The `fine-grained-tool-streaming-2025-05-14` beta header can't be combined with the computer use toolset on Claude Sonnet 5.6. A request that has both the header and `computer_toolset_20260801` returns a 400 error. Delete the header, and replace it with a per-tool setting by adding this field to each user-defined tool that needs it:

```json
{ "eager_input_streaming": true }
```